`SystemPromptPreset` is a `TypedDict` in the Python Agent SDK that configures an agent to use Claude Code's preset system prompt. Two fields are required: `type` must be `"preset"`, and `preset` must be `"claude_code"`. An optional string field, `append`, holds additional instructions that are appended to the preset prompt.

```python
class SystemPromptPreset(TypedDict):
    type: Literal["preset"]
    preset: Literal["claude_code"]
    append: NotRequired[str]
    exclude_dynamic_sections: NotRequired[bool]
    snapshot: NotRequired[bool]
```